**The `type` field of `DeletedUserProfile` (Claude API)**

On the `DeletedUserProfile` object, `type` states the object type. The Claude API returns this object from the Delete User Profile endpoint, `DELETE /v1/user_profiles/{user_profile_id}`, and the field has exactly one possible value there:

```json
"type": "user_profile_deleted"
```

The string is the same whichever profile was deleted. The identity of the removed profile is reported separately, in the object's `user_profile_id` field.